**Some of our Claude groups have a SCIM badge and some don't. What's the difference, and how do I make my own?**

The badge marks groups synced from your directory. In the centralized management parent console at admin.claude.com (beta, Enterprise plans), a SCIM group takes its name and membership from your identity provider. You can open it to see its members.

To build a group by hand, select "Add group". Open that group to rename it, or to add and remove members by name or email.

The Groups tab shows every group under the parent organization with its member count, and you can filter by source or search by name. To delete a group, use its actions menu.